**Q: Can Claude's browser use tool keep a key pressed, or pause while a page loads? For how long?**

Both are possible, for up to 30 seconds per call. The `browser_toolset_20260801` toolset on the Claude API includes `hold_key`, which takes `text` (a key or chord) and `duration`, and holds that key or chord for `duration` seconds. The `wait` member takes `duration` and simply pauses that many seconds. For either member the range is 0 to 30.

A three-second `wait` has this input:

```json
{ "duration": 3 }
```

Claude is told about the range, but the API doesn't enforce it. Since your application runs these calls, it should validate `duration` before acting.